Guests at Marguerite's boutique hotel keep asking the front desk what to do in town. She would like the hotel's guest app to suggest tours, with different ideas for different kinds of travelers and budgets, and she passes the request to her developer.

The developer can use `activity-search`, a component of the Amadeus Travel Builder plugin for Claude, made by Amadeus. Its marketplace listing describes it as a way to write application code that calls the Amadeus Travel Builder APIs for tours and activities. The listing names top activities at a destination, and smart product recommendations filtered by criteria that include traveler type, interests and price.

For the hotel app, top activities at a destination suit a general list of things to do in town. The filtered recommendations suit a guest who has stated interests or a price preference.